A network engineer moves the address that serves Claude in Office to a different port over the weekend. On Monday, staff open Excel and find their chat history empty.

The cause is the origin. The Claude Office add-in's storage belongs to the `scheme://host:port` of the page Office loads, as the `claude-for-msft-365-install` plugin's export documentation explains. Serving the add-in from a new host, switching `https` to `http`, or using a different port creates a new origin, and a new origin gets a new, empty storage bucket. The old bucket still exists on each machine, but nothing reads it.

Rebuilding a machine or wiping the browser profile is a different and worse case. The data is then gone, and Anthropic cannot restore it.